Lena administers the databases at a mid-sized software company. A colleague wants to run the team's Claude Code sign-in service on Cloud Run against a small Postgres instance, and she asks how many connections it could open at peak.

Each Claude apps gateway instance holds up to `store.max_connections` Postgres connections, and the default is five. The Cloud Run flag `--max-instances` caps scaling; the Google Cloud worked example, which is not a supported production deployment, sets `--max-instances=8`. Eight instances at the default come to 40 connections.

That total isn't the whole figure, because a rolling update starts extra instances and those have to be counted too. Lena checks the result against the connections her database has left for the gateway.